**Q: New to Claude Code hooks. Can my hook script fire a slash command or make a tool call?**

No. A command hook, which runs a shell command at a point in Claude Code's lifecycle, communicates only through stdout, stderr and exit codes. It can't trigger `/` commands or tool calls. HTTP hooks, which POST event data to an endpoint, communicate through the response body instead.

What a hook can do is give Claude text. Anything returned via `additionalContext` is injected as a system reminder, which Claude reads as plain text.